Anthropic's guidance "Preparing your security program for AI-accelerated offense" includes two measures for shrinking attack surface. One is to decommission unused systems, on the grounds that legacy services with no clear owner are typically also unpatched. The other is to minimize what each service exposes, by denying network ingress by default and limiting API surface area to what is actually required.